Running on Anthropic-operated infrastructure limits where one path in Claude Commerce Agents can go: there is no Vertex AI, Bedrock, or Foundry version of it. That path is Managed Agents. Two targets remain in the commerce-agents support matrix, the Anthropic API and an in-house gateway. The gateway route requires a pass-through proxy in front of the deploy script and session endpoints, and a deployment selects it by setting `ANTHROPIC_API_URL` for the deploy script.